Claude built a reading tracker for a school librarian in a chat, but his iPad's Home Screen looks the same as before. A custom widget from Claude for iOS (beta on Pro, Max, and Ultra; iOS 26.4 or iPadOS 26.4 or later) has to be added by hand, with the same steps on iPhone and iPad:

1. Open the Claude app once so the device gets the widget.
2. Touch and hold the Home Screen, then tap "Edit."
3. Tap "Add Widget."
4. Choose Claude, then swipe to Widgets in the size you want.
5. Tap "Add Widget." A sheet opens.
6. Tap "Choose," then tap your widget.
7. Tap outside the sheet to close it.

For the librarian, step 6 is where he picks the reading tracker.